A subtitling studio has an assistant that searches caption files, fixes timing typos and occasionally looks up how a place name is spelled. Its developer must choose where to host it, and finance would like the AWS options considered.

The assistant's abilities map onto the agent toolset of Claude Managed Agents, a set of built-in tools that Claude uses during a session. Three platforms offer it: the Claude API, Claude Platform on AWS and Amazon Bedrock. On each one it comes through the Managed Agents API, in beta, for all models, and it requires the `managed-agents-2026-04-01` beta header.

One difference decides the choice. Amazon Bedrock is the only platform without `web_fetch` and `web_search`, although AWS's Web Search Tool can supply search there through Amazon Bedrock AgentCore Gateway. For built-in spelling lookups on AWS, the developer picks Claude Platform on AWS.